**Q: Hit the turn limit in the Python Agent SDK and `message.result` is `None`. Shouldn't the error text be there?**

No, it goes in `errors`. On the `ResultMessage` dataclass in `claude-agent-sdk`, these fields split by `subtype`. The `errors` list holds loop-level error strings, such as the max-turns message, and is populated only on the `error_*` subtypes like `"error_max_turns"`. On those subtypes `result` is `None`.

Two fields work the other way and are populated only on `subtype="success"`: `result`, the text of the final assistant message, and `api_error_status`, the HTTP status code of the terminating API error. The status is `None` when the turn ended without such an error.

```python
def show(message):  # message is a ResultMessage
    if message.subtype == "success":
        print(message.result, message.api_error_status)
    else:
        print(message.errors)
```